**The Prefix checks page and its model list**

The Prefix checks page lists the Claude models that have preserved thinking, the Claude API behavior that validates replayed `thinking` blocks against the conversation that produced them. Today the list is Claude Fable 5.2, Claude Mythos 5.2, Claude Fable 5.1, Claude Mythos 5.1, Opus 5.5+, Sonnet 5.5+ and Claude Haiku 5.5. Its advice for these models is to go append-only: add new content to the conversation without changing what was already sent.